**When git can't sign in to install a Claude Code plugin marketplace**

Installing a plugin marketplace in Claude Code can run into trouble if git is unable to sign in. For that case, Claude Code advises signing in and then restarting. This guidance shipped in version 2.1.361 (January 6, 2027), together with a command that jumps straight to the Errors tab: `/plugin errors`.